# Questions and answers on running the m5-onboard skill

The m5-onboard skill belongs to the cwc-makers plugin and provisions M5Stack ESP32 devices.

**Which operating systems does it support, and how is the port written?**
It runs on macOS, Linux and Windows. Port names look different on each, even though the pyserial library abstracts the lookup, so the skill says to pass the form that its `detect.py` script reports.

**Is sudo an acceptable answer to Linux serial-port permission errors?**
For a single run, `sudo python3 scripts/onboard.py ...` works. The skill prefers a permanent fix, `sudo usermod -aG dialout $USER`, followed by logging out and in again because only new sessions receive the group change. It rates group membership as strictly better, since pyserial can afterwards open the port cleanly in user mode.

**What cures "esptool not found" on Windows when the esptool flashing tool is used outside the skill?**
Any of three fixes will do. The command `python -m esptool ...` works whatever PATH contains. Alternatively, `%APPDATA%\Python\Python3XX\Scripts` can be added to PATH through System Properties → Environment Variables, or the Python installer can be re-run with "Add Python to PATH" ticked.

**How is a forked or customized app bundle installed?**
Point the `M5_BUDDY_DIR` environment variable at it, using `export M5_BUDDY_DIR=/path/to/buddy/device` on Unix or `$env:M5_BUDDY_DIR="C:\path\to\buddy\device"` in PowerShell. The skill reserves the variable for the unusual case of a bundle outside the clone.

**Can the downloaded firmware be deleted?**
Yes. The cache sits at `~/.cache/m5-onboard/` (or `$XDG_CACHE_HOME/m5-onboard/`), and a run that follows a cleanup re-downloads the firmware. A missing directory is created at mode 0700, and files are MD5-verified on write and again on a cache hit.